**Briefing for Finance Teams: Fiscal and Cash Functions in Bling MCP**

*What it is.* Bling MCP appears in the Claude marketplace as a plugin for accessing and managing a Bling account directly in Claude. The listing identifies it as Bling's official Model Context Protocol connector and describes Bling as Brazil's leading e-commerce platform. Two of the plugin's capability areas concern finance staff directly.

*Invoicing and fiscal work.* This area centers on NF-e invoices and tax documents. Staff can use the plugin to verify the status of a tax document, to check which NF-e invoices are pending, and to monitor fiscal compliance. Three tools carry the NF-e label in their names:

- `generateSalesOrderNfe`
- `authorizeNfe`
- `getNfe`

*Financial health.* The second area is about visibility into the business's money. It covers summaries of daily revenue, the state of accounts receivable and accounts payable, and cash flow. Its tools include the following:

- `createAccountPayable`
- `createAccountReceivable`
- `listAccountPayables`
- `getAccountReceivableBoletos`
- `getBordero`

*Telling the areas apart.* A question about a pending NF-e invoice or a tax document's status belongs to invoicing and fiscal work. A question about the day's revenue, amounts owed in either direction, or cash flow belongs to financial health.